`thinking.display: "omitted"` is a setting for extended thinking on the Claude API that leaves thinking content out of responses so that streaming is faster. It arrived with the `display` field on March 16, 2026.

```
thinking.display: "omitted"
```

Responses still contained thinking blocks, but the `thinking` field in each was empty. The `signature` was preserved for multi-turn continuity. The setting did not alter billing.